Marta maintains three small web services and wants to steer work on all of them from her phone during a train ride. She starts Claude Code in one terminal, connects it to her phone, and then looks for a way to add a second remote conversation to the same process. She finds none.

She is using Remote Control, the Claude Code feature that connects claude.ai/code or the Claude mobile app to a session running on her own machine. Outside of server mode, each Claude Code instance supports one remote session at a time, so her interactive process is already at its limit.

Server mode fits her goal, because it runs multiple concurrent sessions from a single process. She starts it on her machine before leaving:

```bash
claude remote-control
```

Her computer has to stay on, and that process has to keep running while she travels.